**Q: I put `{session_id}` in my S3 mount URI when creating a Managed Agents session on Amazon Bedrock. Do I have to work out the real folder name myself afterward?**

No. The session object that the beta Create Session call returns already has it. For an `s3_mount` resource, meaning an S3 folder mounted into the session's sandbox, the returned `s3_uri` has the `{session_id}` template filled in and ends with exactly one trailing `/`.

In Anthropic's example, the request sends this value:

```
s3://acme-agents/outputs/{session_id}/
```

The session is created with the ID `sesn_011CZkZAtmR3yMPDzynEDxu7`, and the response's `resources` entry reports:

```
s3://acme-agents/outputs/sesn_011CZkZAtmR3yMPDzynEDxu7/
```

Your code can read that field to locate the session's folder.